A reporter covering banking technology doubts that tools built on language models can get through the reviews that banks run before trusting a model. She looks for a vendor executive who has spoken on the record.

Miguel Rios Berrios, CTO of Parcha, has. Parcha sells AI customer due diligence tools to banks and fintechs, and in Anthropic's customer case study he says: "Our bank-grade compliant tools are built and certified using Claude models, passing some of the most challenging model governance evaluations in the industry." Model governance evaluations are reviews of whether a model-based system is fit for an institution to use.

The statement is the CTO's own claim about Parcha's tools, so the reporter quotes it with his name and title. He offered it in explaining why Parcha, after two years of building with Claude models, selected the Claude Agent SDK.